Claude Desktop doesn't catch every problem with the remote server and Claude Code that an administrator preinstalls on a Linux host for SSH remote sessions. Checking `/usr/libexec/claude-desktop-ssh` is therefore the administrator's job: ownership and permissions, file types, version-based names and the file system that holds the folder. When one of these conditions isn't met, users can see a card in Claude Desktop that reads "Ask your admin to check Claude's installation".